The "X" icon is the cancel control for dictation, the feature that turns spoken prompts into text in Claude for iOS and Claude for Android. After speaking a prompt, a user can tap either the arrow icon or the "X" icon. The arrow sends the prompt to Claude, while the "X" cancels it without sending.